**Comparison: what the Tier 3 Kubernetes example enforces and what it leaves open**

The claude-cookbooks repository from Anthropic shows how to host a Claude Agent SDK agent on Kubernetes with a pod per session. In three areas it supplies part of a capability and names the remainder as the operator's job.

| Area | Provided | Not provided |
|---|---|---|
| Access | Per-tenant session ownership, enforced by the gateway | A real identity provider (IdP) |
| Egress | A NetworkPolicy limiting agent pods to the egress proxy and DNS | DNS-level egress control |
| Observability | What `OTEL_EXPORTER_OTLP_ENDPOINT` gives for free | Anything beyond that |

*Access.* Ownership works through `GATEWAY_TENANTS`, in which every bearer token corresponds to a tenant. Whichever tenant creates a session is its owner, and any other tenant receives a 403. The weak part is the credentials: they form a static map, and nothing issues, rotates or revokes them or applies per-tenant RBAC. The two parts are separable. Replacing `authenticate()` with your IdP, as the README directs, leaves the ownership checks as they are.

*Egress.* DNS traffic on port 53 may go to any resolver. That choice keeps node-local DNS caches working, and it leaves DNS tunneling available as a residual way to exfiltrate data. Tightening is possible under one condition, namely that the cluster talks to kube-dns/CoreDNS directly. For that case, `manifests/network-policy.yaml` carries a note showing the change.

*Observability.* The README claims no more than what comes free with `OTEL_EXPORTER_OTLP_ENDPOINT`.